**What will I actually be able to do after AI Fluency for Scientists?**

The Claude Academy course AI Fluency for Scientists (beta) sets three learning outcomes:

- **Work around sensitive data.** You learn to get help analyzing sensitive data without sharing the data itself.
- **Request checkable answers.** You learn to ask for answers that show the code, the assumptions and the sources, so that you can verify them.
- **Delegate and verify.** You learn to hand off a whole workflow and then test whether you can trust the result.

The course teaches these skills mostly through short hands-on exercises in Claude, and it assumes no prior experience with AI.